Before his team installs anything new, Rafael, who runs sales operations at a mid-sized manufacturer, likes to know who built it. A rep has asked to add a buyer research plugin to Claude, and Rafael wants to check whether anyone has confirmed the maker's identity.

On the Claude marketplace page for the Humantic AI plugin, the developer tier reads "Verified". The page explains the label in one line: "Verified plugins come from developers whose identity Anthropic has verified." The developer named on the listing is Humantic AI, Inc. Rafael therefore learns that Anthropic has checked the identity of the company behind the plugin, and that explanation is about the developer's identity. The same listing also shows him what the plugin contains, which is a connector to mcp.humantic.ai and seven sales skills, so he can review those parts as well.